"Just tell me yes or no: are they ripping us off?" a head of product asks about a competitor's new tool. The infringement-triage skill in the ip-legal plugin of Anthropic's claude-for-legal repository will not supply that answer. It states that it never concludes infringement or non-infringement, and calls this "The loudest guardrail."

What Claude is told to produce is a flag list with direction: what cuts toward the senior party, what cuts toward the accused, and what is mixed. The skill explains that infringement analysis is fact-intensive and legally complex, and that acting on a triage without attorney review is how companies end up on the wrong side of fee awards, Rule 11 sanctions, declaratory-judgment actions and, for patents, treble damages. The head of product can take the flags to an attorney, who decides.